**Q: What does a client actually get back once a developer goes over their spend cap on the Claude apps gateway, and how long does the block last?**

When a developer is over any cap, their `/v1/messages` requests fail with status `429`, error type `billing_error`, and the header `x-should-retry: false`. The response also carries a `retry-after` header with the seconds until the cap's period ends; gateway servers before v2.1.225 didn't send that header.

The block continues until an admin raises the cap or, if the cap is above $0, until it resets. A `"0"` cap blocks every request and a reset doesn't lift it, so waiting won't help in that case and an admin has to raise it.